**An edit that `/rewind` stopped restoring**

Edits made through Bash are not restored by Claude Code's `/rewind` command, and one more kind of edit joined that group in version 2.1.309. The command in question lost its simulated file-edit preview, and it now triggers the ordinary Bash prompt and executes exactly as it was written. That command is `sed -i`.